**One pause and one finish: tracing a single Claude tool call in logs**

A log of a one-call tool exchange on the Claude Messages API shows two stopping points. The earlier one is a pause: `claude-opus-5-6`, asked to book a meeting, cannot confirm anything until the calendar result arrives. The later one comes after your code has returned that result, when the content is a sentence meant for the person who asked. Each response reports which point it represents in its `stop_reason` field. The pause is labeled `"tool_use"`, and the finish is labeled `"end_turn"`.

```text
stop_reason: tool_use
stop_reason: end_turn
```